In her first week of law school, Hana already has her own way of summarizing court opinions and laying out course notes. She wants study help that follows her habits instead of imposing a template.

The law-student plugin in Anthropic's Claude for Legal repository starts by learning about her. She runs the about-you interview, which covers her classes, the bar and her learning style:

```
/law-student:cold-start-interview
```

Two further commands work in the format she prefers:

```
/law-student:case-brief
/law-student:outline-builder
```

With `case-brief`, a case is briefed in the student's preferred format. With `outline-builder`, an outline is built in the student's format, or an existing one is extended, so Hana can use it both to start a course outline and to add to it as the term goes on.